**Where should `ListWorkspaces` go in an IAM policy for Claude Platform on AWS? I lumped it in with my workspace ARN statement.**

Move it to a statement whose resource is `"*"`. The action `aws-external-anthropic:ListWorkspaces` is scoped to the account, and naming a workspace ARN on an account-scoped action has no effect. Splitting the statements looks like this:

```json
[
  {
    "Effect": "Allow",
    "Action": ["aws-external-anthropic:GetWorkspace"],
    "Resource": "arn:aws:aws-external-anthropic:*:*:workspace/*"
  },
  {
    "Effect": "Allow",
    "Action": ["aws-external-anthropic:ListWorkspaces"],
    "Resource": "*"
  }
]
```

Despite the similar name, `GetWorkspace` can stay under the workspace ARN, alongside actions such as `CreateInference`. These two statements are an excerpt, and a full custom policy also grants `sts:GetWebIdentityToken` and `sts:TagGetWebIdentityToken`.